**Four mistaken assumptions about thinking on the Claude API**

Thinking lets Claude reason before it answers, and a request configures it through the `thinking` field. The feature is stable on the Claude API, Amazon Bedrock, Claude Platform on AWS, Claude Models on Google Cloud and Microsoft Foundry. Each assumption below sounds reasonable and is wrong.

**"One `thinking` value means one behavior everywhere."** What a value does is defined model by model. A setting tested on `claude-opus-4-6` tells you about `claude-opus-4-6`. Check it again before relying on it with `claude-sonnet-5-5`.

**"Turning thinking on changes nothing else about the request."** How much of the reasoning is shown is governed by `display`, which has defaults, and requests that use thinking are subject to limits. Look up both. Hiding the text is no way to save money, because every `display` value produces the same bill.

**"Reasoning always arrives in one kind of block."** There are two kinds. A response can hold the ordinary thinking block, and it can also hold a redacted thinking block. A parser written for only the first type is incomplete.

**"Thinking sits outside the conversation's token accounting."** It takes up room in the context window, the span of tokens that Claude works with. It also interacts with prompt caching, which bills earlier turns, thinking included, at the cache read rate. Some changes invalidate that cache. Keep the thinking settings the same so that it keeps matching, and expect misses from the first cleared block if you use thinking block clearing to remove reasoning from earlier turns.